**Q: Am I right that Anthropic keeps its own plugins in a different GitHub repo from the community ones?**

Yes. The README of anthropics/claude-plugins-community, which holds community-contributed plugins for Claude Cowork and Claude Code, names two related repositories. Anthropic-maintained plugins are in anthropics/claude-plugins-official. The other is anthropics/knowledge-work-plugins, which the README describes as "role-specific knowledge-work plugins." The community repository itself is deprecated and will be archived and then deleted, and its README sends users to claude.ai/plugins to find plugins instead.